Claude Code does not automatically discover commands placed in nested folders, which matters for plugins with 20+ commands, several levels of categories or complex workflows. A plugin that nests its command files has to name every subdirectory as a custom path in its manifest, for example:

```json
"commands": ["./commands/ci", "./commands/deployment", "./commands/management"]
```

This nested layout is the hierarchical structure, as recommended for such plugins in `component-patterns.md`, part of Anthropic's plugin-structure skill.